**Q: I'm curious, why was answering customer questions so hard for a seller at Anthropic? I'd have guessed the same few questions come up over and over and you just memorize the answers.**

Memorizing was difficult because the facts kept moving. According to Anthropic's June 5, 2026 article on Jared Sires, a former account executive there, Anthropic ships product changes every 24 to 48 hours, and customer questions tend to land on the most recent details: batch API SLAs, prompt caching discounts, model pricing and SDK behavior. A good answer meant searching Slack, Google Docs, internal knowledge bases and the developer documentation, then repeating that search day after day with a slightly different set of facts. Sires said that relaying technical documentation to customers "is pretty hard, especially here at Anthropic when your products evolve so quickly."